Five Python notebooks at a wine retailer each contain the same pasted credential, and the analyst who compares tasting notes by meaning edits all five whenever it changes. The notebooks call Voyage AI, the third-party provider covered in Claude Platform's embeddings guide because Anthropic has no embedding model of its own. Embeddings are vectors of numbers that represent a text's meaning.

The convenient place for the model API key from MongoDB Atlas is an environment variable named `VOYAGE_API_KEY`:

```bash
export VOYAGE_API_KEY="<your model API key>"
```

The `voyageai` Python package picks up that variable automatically, so each notebook creates its client with no arguments:

```python
import voyageai

vo = voyageai.Client()
```

When the analyst would rather hand the key over directly, the `api_key` argument does that:

```python
vo = voyageai.Client(api_key="<your model API key>")
```